A smart-greenhouse app has a helper agent waiting on a tool call that would change the watering schedule. The grower changes her mind, and the developer wonders whether stopping the helper leaves that call hanging.

In Claude Managed Agents (beta), interrupting a subagent's thread that is blocked on `requires_action` closes it. The Python call names the thread:

```python
client.beta.sessions.events.send(
    session.id,
    events=[{"type": "user.interrupt", "session_thread_id": thread.id}],
)
```

Each pending tool call receives an error tool result reading "Tool execution was interrupted before completion. Please retry." Then `session.thread_status_idle` is re-emitted directly with `stop_reason: end_turn`. The model is not sampled, so the app should watch for the idle event and expect no written reply from the helper. The `end_turn` here doesn't mean the watering change ran. For a workflow run's thread, don't rely on an interrupt to close pending calls.